A UI designer handing mockups to a Linux team asks what controls a basic Zoom video window usually needs so that her layout leaves room for them. The GTK example in the partner-built Zoom plugin (anthropics/knowledge-work-plugins) offers one model. Its `MainWindow` class derives from `Gtk::Window` and creates each widget with `Gtk::make_managed`. Three `Gtk::ComboBoxText` selectors choose the camera, microphone and speaker. Two buttons are labelled Join Session and Leave Session. Two `Gtk::DrawingArea` widgets show self video and remote video, with SDL embedded in them.

```cpp
m_cameraCombo = Gtk::make_managed<Gtk::ComboBoxText>();
m_micCombo = Gtk::make_managed<Gtk::ComboBoxText>();
m_speakerCombo = Gtk::make_managed<Gtk::ComboBoxText>();
m_joinButton = Gtk::make_managed<Gtk::Button>("Join Session");
m_leaveButton = Gtk::make_managed<Gtk::Button>("Leave Session");
m_selfVideoArea = Gtk::make_managed<Gtk::DrawingArea>();
m_remoteVideoArea = Gtk::make_managed<Gtk::DrawingArea>();
```